To keep client work apart from hobby projects, a freelancer named Nadia points Claude Code at another configuration directory with the `CLAUDE_CONFIG_DIR` variable. Her personal instructions stop applying, and she sees `~/.claude/CLAUDE.md and ~/.claude/rules no longer load here because CLAUDE_CONFIG_DIR is set`. A shorter form of the warning reads `~/.claude/CLAUDE.md no longer loads`.

With `CLAUDE_CONFIG_DIR` set, Claude Code no longer loads those two locations. Instead of copying everything over, she can keep them in two steps. First, she adds this line to the `CLAUDE.md` file in the `CLAUDE_CONFIG_DIR` directory:

```
@~/.claude/CLAUDE.md
```

Second, she makes that directory's `rules` folder a symlink to `~/.claude/rules`, which keeps her rules.